Marta runs financial planning at a furniture importer. Every time she wants help with her forecast, she copies ranges out of Excel, pastes them into a chat window, and then retypes the suggestions by hand, sometimes overwriting a formula with a hard-coded number. She wants the help to sit beside the workbook.

Claude for Excel fits this need. It is an add-in that brings Claude into Excel itself, available to Pro, Max, Team, and Enterprise plans. With her workbook open, Marta can ask questions about it, adjust assumptions while the formula relationships stay intact, debug errors, and build or populate models, all without leaving Excel. She installs it from the "Claude for Microsoft 365" listing on Microsoft AppSource, activates the add-in in Excel, and signs in with her Claude account.